Priya leads a team that runs a Claude-powered booking assistant for a chain of dental clinics. Her manager keeps asking for it to be "faster," and each tweak starts an argument about whether the answers got worse.

The Claude Cookbook guide "Latency Optimization on the Claude API" (published November 2, 2026) tells teams to define "good enough" before touching any latency lever. The winning configuration has to be both accurate and fast, and several levers trade capability or cost for speed. Priya writes down two things: the share of tasks that must be correct and the wait that her patients will accept. A change counts only if it satisfies both.

The guide's fictional insurer, Acme, tolerates one wrong answer in twenty, but that target is Acme's own. Priya's numbers depend on her product, her users, and her tolerance for errors.